Dana runs a small ceramics studio, and her Gmail inbox holds years of retailer deals, newsletters and delivery notices. On slow afternoons she ticks checkboxes message by message, and the pile grows back faster than she clears it.

Claude in Chrome, Anthropic's browser extension, fits this job. It can scan a Gmail inbox, pick out promotional and marketing emails, newsletters and automated notifications, and present them as a list. Dana reads through that list and decides what to delete in bulk, so she no longer opens each message separately.

She logs into Gmail, starts a Claude in Chrome session, and asks: "Find emails I likely don't need so I can review and bulk delete." She adds what to flag and what to skip. Claude flags the candidates and is instructed to wait for her approval before deleting them.